A VNC server with no password should be reachable from localhost only, which means starting it with `-localhost` and, in a container, publishing its port just to the host's loopback with `-p 127.0.0.1:5900:5900`. The desktop behind it should be a throwaway inside a sandbox, never the developer's own. The stated reasons are that screen contents steer the next move of the model (the default is `claude-sonnet-5-5`) and that anything it types into a focused terminal gets run. Any other target calls for first reading "Running a computer toolset safely" in the SDK's tool helper docs. These cautions come from the README of Anthropic's Computer Toolset Quickstart.